# Reference card: extra information that Claude Code 2.1.145 began to deliver

Claude Code 2.1.145 (May 19, 2026) gave several recipients more to work with. This card is arranged by who received it.

**Authors of Stop and SubagentStop hooks.** Hooks receive input from Claude Code when their event fires. For these two events the input grew by the fields `background_tasks` and `session_crons`. A hook that reads them should not expect them on earlier versions.

**Authors of status line scripts.** The status line is fed JSON, and that JSON started to include information on the GitHub repo and PR. The addition was conditional on detection, so a script has to cope with its absence.

**The model reading a big file.** When a whole-file read went over the token limit, the Read tool no longer answered with a hard error. It returned the first page, truncated, along with a notice reading "PARTIAL view".

**People shopping for plugins.** The Discover and Browse screens of `/plugin` revealed a plugin's contents before it was installed: commands, agents, skills, hooks and MCP/LSP servers. This followed two additions made just before:

| Version | Date | Shown in `/plugin` |
|---|---|---|
| 2.1.143 | May 15, 2026 | Projected context cost in the marketplace browse pane, as per-turn and per-invocation token estimates |
| 2.1.144 | May 19, 2026 | When a plugin was last updated, in the browse and discover panes |
| 2.1.145 | May 19, 2026 | The components a plugin provides |